**My consent rule checks whether the last role was `user`. Still valid with async tools?**

*Older logic in our Claude API app: Claude ends its turn, a `user` message follows, and we let the next risky call through.*

That rule no longer holds up. With async tools, after Claude ends its turn your application can send a `user` message containing only late results, which are results delivered later in the conversation than their calls. The role says `user`, but the person didn't write it.

Don't count such a message as approval of a risky call in Claude's next response. Base the decision on your own records, filled by the approver or the checking system, and refuse the call until they show that the approval passed.